Noor, a technical writer, has a long list of Claude Code skills to scroll through. Copying from a tmux session in iTerm2 does not work for her, and in VS Code she wants a clear view of token use.

Three changes in Claude Code 2.1.121 apply. The `/skills` command gained a type-to-filter search box, so she can find a skill in a long list without scrolling. The `/terminal-setup` command now enables iTerm2's "Applications in terminal may access clipboard" setting, which lets `/copy` work, including from tmux. In VS Code, `/context` now opens a native token usage dialog.

On 2.1.121 or later, Noor runs `/terminal-setup` in iTerm2, types part of a skill's name in `/skills`, and uses `/context` in VS Code.